**Q: Can someone give me a curl command that pulls one RBAC role from the Claude API? I'm not sure how the key gets passed.**

Pass the API key as a Bearer token in the `Authorization` header. Set `RBAC_ROLE_ID` to the role's ID and `ANTHROPIC_API_KEY` to your key, then run:

```bash
curl https://api.anthropic.com/v1/organizations/rbac_roles/$RBAC_ROLE_ID \
    -H 'anthropic-version: 2026-10-21' \
    -H "Authorization: Bearer $ANTHROPIC_API_KEY"
```

This calls the Get RBAC Role endpoint, `GET /v1/organizations/rbac_roles/{rbac_role_id}`. The `Authorization` header is in double quotes so that the shell expands the key variable. The `anthropic-version` header is optional for this endpoint. On success you receive HTTP 200 with an `RBACRole` object. The RBAC Roles API is available only to Claude Enterprise organizations.